**Q: I set up a `Notification` hook in Claude Code to ping me when Claude needs permission for a tool, but the ping always shows up late. Can I get it right away?**

The delay is built in. Claude Code runs a `Notification` hook with the `permission_prompt` type only after the prompt has waited about six seconds. For a signal the moment Claude asks for permission to use a tool, use a `PermissionRequest` hook, which runs when Claude Code is about to ask you.

One prompt is an exception. Claude Code doesn't run `PermissionRequest` hooks for a sandboxed command's network request. To hear about that prompt, keep using the `permission_prompt` notification type.